**Why permission prompts can return in an auto mode session**

A Claude Code session that was running without prompts may begin asking for your approval again. One cause is the number of actions rejected by the classifier model that reviews Claude's work in auto mode. Three consecutive blocks trigger the change, and so does a total of 20. Reaching either number pauses auto mode and hands the decision to you. Once you approve the action in the prompt, auto mode picks up again. These two numbers are known as the repeated-block thresholds.